**Do I have to divide by vector norms to get cosine similarity from Voyage AI embeddings?**

No. Voyage AI returns embeddings already normalized to length 1, so the dot product of two vectors equals their cosine similarity. In Python, NumPy's `np.dot` is all the scoring you need:

```python
import numpy as np
import voyageai

vo = voyageai.Client()
documents = ["Sample text 1", "Sample text 2"]

doc_embds = vo.embed(documents, model="voyage-4", input_type="document").embeddings
query_embd = vo.embed(["Sample query"], model="voyage-4", input_type="query").embeddings[0]

similarities = np.dot(doc_embds, query_embd)
```

The result holds one score per document, and each score can be read as either dot-product or cosine similarity. The dot product is also the quicker of the two to compute.